**Q: Does a running tunnel client notice when I change the stored connect token, or must something restart? This is an MCP tunnel on Claude Enterprise.**

The tunnel client reads the connect token when it starts, so the replacement procedures bring up a client that starts with the new value. On Helm, that means rolling out new pods. On Docker Compose, you start a second tunnel client beside the old one, and it reads the new token.

Expiry matters even for a client that is already running: it disconnects soon after its token expires. Whenever an Owner hands you a new token, write down its expiry date so that you can schedule the next replacement in time. Keep the old token active until every install has switched, since revoking it disconnects any install still using it.